**One of my own custom tools opens a page in the same browser Claude is driving. Can that tool's result report the new tab list?**

Not with a `browser_state` block. That block, which tells Claude about open tabs and state changes in the browser use tool (`browser_toolset_20260801`), is valid only on a result that answers a browser member call such as `screenshot` or `list_tabs`. On your custom tool's result, the Claude API rejects it with `invalid_request_error`. Include the tab in the `tabs` inventory of a successful browser member result instead.

Two more placement limits apply: the block can't appear on an `is_error: true` result, and a result holds at most one. Apart from `browser_state`, a member result accepts only `text` and `image` content blocks.